In a Slack Connect channel shared with another organization, a Claude Code agent set to "allow" still gets no more than "channel" access, which limits its responses to that channel's own content and configuration. The same setting covers Slack channels that include guest users, and its third value is "restrict". When an agent is created, the Claude API's compliance feed reports the setting on the `ccr_agent_created` activity from GET `/v1/compliance/activities`, unless the agent simply inherits the default policy. The field is called `guest_policy`.